**Q: I built a little report of which Claude Enterprise roles have which features. It just looks for rows like `action: "chat"`, but some roles come out nearly empty when they clearly shouldn't. What am I missing?**

Most likely the blanket rows. The Claude API's List RBAC Role Permissions endpoint (`GET /v1/organizations/rbac_roles/{rbac_role_id}/permissions`) can return an `organization` permission whose `action` is `capability_access_all` or `capability_access_all_ga`. Code that enumerates per-feature grants should treat such a row as granting every product-feature entitlement it covers; otherwise it under-reports the role's effective access.

For `capability_access_all`, that means every product-feature entitlement except `inference_hooks_inspection`, which needs its own row. For `capability_access_all_ga`, it means the subset of those for stable features, as it stands at permission-check time. Don't count model-access entitlements under either mode. The RBAC Roles API serves Claude Enterprise organizations only.